**Q: I've had a Flexi loan with Bajaj Finance for a while. My understanding is that the Bajaj Finance connector for Claude can tell me how much I can still withdraw on it, as well as showing my regular loans. Is that right?**

That is correct. Flexi loan details are part of what the Bajaj Finance connector lets you check in Claude, and those details include available withdrawal limits. It also lets you view your active loans, with their status, EMI amounts (the equated monthly instalments you pay) and outstanding dues. Among the connector's tools are `loan_flexi`, `loan_summary` and `loan_dues`. The connector is read-only, so it retrieves this information without making payments or changing your account.